An NCT id enters a search list only if it appeared in a tool result; the route used is written in `"source"` and the registry's total in `"total"`. Building such a list from the open web is reserved for a run with no registry route, when the brief calls for it. The reason given by the Clinical Trial Forecast skill in anthropics/life-sciences is that `web_search` alone cannot list a registry search completely.